`next_page` controls paging on Get Chat Project Usage and Get Project Usage, the two Claude Enterprise Analytics API endpoints used to find claude.ai project names. After each response, repeat the request with `page` set to the `next_page` value you received. When `next_page` comes back as `null`, you have every page and can stop. If you call these endpoints through an SDK or the `ant` CLI, the tool can request the pages for you.